Ten AI projects that produce value matter more than a thousand that merely bloom, in the view of the executive who leads the Center of Excellence for AI at Cox Communications. That executive, Eric Pace, used the contrast between "a thousand flowers" and "10 that produce value" to summarize how Cox selects AI work. The remark appears in Anthropic's June 25, 2026 Q&A on scaling Claude across Cox, the third-largest cable provider in the United States.